An expense tool sends receipts to Claude Sonnet 5.5 at `low` effort and uses structured outputs, the Claude API feature that makes the response text JSON matching a schema. The JSON is well formed, yet some totals are off.

The cause is skipped reasoning. Given a JSON task that takes a few steps, such as adding up figures from a document, applying a rule or ranking items, Claude Sonnet 5.5 frequently replies without thinking first, especially at `low` and `medium` effort. Structured outputs leave only JSON in the response text, so thinking is the sole place to do the arithmetic. Without it, accuracy can drop.

The developer can use adaptive thinking and end the system prompt with this line:

```text
Think the problem through before you answer.
```

Alternatively, `xhigh` effort with adaptive thinking gives the best accuracy on such tasks, using more output tokens than `high`.